Entering plan mode and starting on a task in one step became possible in Claude Code 2.1.72 by adding an optional description after the command, as in `/plan fix the auth bug`. For users working over SSH, that version also offered a route around the clipboard: the focused selection can be written straight to a file by pressing `w` inside `/copy`.